A QA tester has Claude Code click through a desktop application on two Macs. On the older Mac, it no longer works after an update. On the newer one, it works, except that Claude won't operate one particular app.

The feature is computer use, which lets Claude operate apps on the Mac. Claude Code 2.1.339 (December 7, 2026) changed it in two ways on macOS. It began to require macOS 14 or later, and it began to refuse apps that are on the Claude desktop app's denied apps list.

For the older Mac, the tester should check the operating system version; anything before macOS 14 doesn't meet the requirement. For the refused app, she should check whether it is on the denied apps list in the Claude desktop app, since computer use in Claude Code refuses apps on that list.